**If Claude Sonnet 5.6 always thinks, what knob do I have in Go to make it go deeper on hard contract-review questions, and where does it start?**

Use `Effort`, a field under `OutputConfig` in the Anthropic Go SDK request. On Claude Sonnet 5.6, as on Claude Opus 5.6 and Claude Opus 5.5, it is the control for how deeply the model thinks. When you don't set it, these three models use `medium`, so raise it for harder questions and lower it for lighter ones. Claude Opus 5 starts from a different default, `high`.

The `Thinking` field doesn't offer a depth control on the three always-thinking models: a token budget through `ThinkingConfigParamOfEnabled` returns a 400, and so does switching thinking off with `OfDisabled`.